The Opus 4 series models Claude Opus 4.6, Claude Opus 4.7 and Claude Opus 4.8 each have a 1M context window on Claude Platform. Opus 4.8 is the most capable of the series, writes in a clearer, warmer way, and charges no long-context premium. Reaching it from Opus 4.7 involves a model-ID swap plus prompt re-tuning, with no new breaking changes. The older Opus 4.6 supports adaptive thinking, which is recommended, and 128K max output tokens, although large outputs require streaming.